**`stop_sequences` with Claude thinking**

`stop_sequences` is a Claude API request field whose sequences end a response when Claude writes them. With thinking, matching happens only outside the thinking. If Claude produces one of the sequences while it reasons, the response carries on. For example, a request that lists `END` as a stop sequence isn't cut short when Claude writes `END` during thinking.